`display` has four values that determine what `thinking_delta` events hold when the Claude API streams Claude's thinking:

- `"titles"`: each event with text carries one thinking title.
- `"updates"`: progress update blocks carry text, and reasoning blocks carry an empty string.
- `"omitted"`: at least one event arrives, with an empty string.
- `"summarized"`: events carry the summary text, which on some models arrives after the reasoning ends.